Cloud Run, Cloud Functions, App Engine, Compute Engine (GCE), and Google Kubernetes Engine (GKE) with Workload Identity can all federate to the Claude API. What they have in common is access to the instance metadata server, which hands out a Google-signed identity token for the service account attached to the workload. Any Google Cloud compute environment that can reach that server qualifies. Through Workload Identity Federation (WIF), the token is then exchanged for a short-lived Claude API access token.